**Case study: one prompt fix, two Claude model families**

A writing tool runs on both Claude Opus 5 and Claude Sonnet 5. An engineer adjusts the Claude Opus 5 prompt with a technique for response length that names Claude Opus 5, and then proposes copying it to Claude Sonnet 5.

The proposal looks reasonable, because response length appears in both prompting guides. For Claude Opus 5, response length and verbosity are differences from prior Opus models, together with user-facing progress updates, written deliverable length, task scope and over-verification, subagent control and self-correction. For Claude Sonnet 5, response length is a difference from Claude Sonnet 4.6, alongside tool use triggering, literal instruction following, and design and frontend defaults.

A shared topic does not make the technique portable. In Anthropic's prompting best practices, a technique that names a model counts as measured on that model, and it should be tested against your own evaluations before use on another. Only techniques with no model named apply across current Claude models, which include Claude 4.6 and later models and Claude Haiku 4.5. The team therefore runs its evaluations on Claude Sonnet 5 before deciding.

The same check applies to later upgrades inside each family:

- **Claude Opus 5.5** differs from Claude Opus 5 in areas such as prompts written for thinking disabled and tools for complex visual inputs.
- **Claude Opus 5.6** differs from Claude Opus 5.5 in areas such as research and long agent tasks, progress updates, and the detail and length of written work.
- **Claude Sonnet 5.5** differs from Claude Sonnet 5 in areas such as initiative and scope, running without up-front thinking, JSON output on reasoning tasks, tool use in chat, tool-call handling and complex visual inputs.
- **Claude Sonnet 5.6** has a guide covering reducing thinking, unrequested changes, computer use, system prompt rules and formatting instructions.